**Why a Claude Sonnet 5.5 response may lack a thinking block**

A Claude API response from Claude Sonnet 5.5 that holds an answer but no `thinking` block can be normal, even when the request asked for summarized thinking. On a puzzle about scheduling five talks in the Claude Cookbook, the summary ran to 813 characters at `"xhigh"` effort and 423 at `"high"`, but was 0 characters long at both `"medium"` and `"low"`. The model is free to judge, at the lower effort settings, that reasoning is unnecessary. This behavior comes from adaptive thinking. Python code that measures the summary can handle the missing block by filtering on type:

```python
summary_chars = sum(len(b.thinking) for b in response.content if b.type == "thinking")
```